**Q: Our Grid admin removed the org-wide Claude app installation last week and Claude went silent. That cleared out the Claude Tag transcripts too, didn't it?**

It didn't. On Slack Enterprise Grid, removing an org-wide installation of the Claude app stops Claude from responding but deletes nothing that Claude Tag stores on Anthropic's side. That holds whether the Grid admin removed it from the whole grid or from just one of its workspaces.

Deleting the data is a separate step taken in your Claude admin settings. An Owner disconnects the grid, or disconnects a workspace that has its own pairing. Disconnecting the grid doesn't reach individually paired workspaces, which stay connected and keep their data until each one is disconnected.